**Tab completion for `mcp-inspector` flags — does it exist?**

It does, for bash, zsh and fish. The MCP Inspector CLI's `--completion` flag takes the shell name, prints a completion script for `mcp-inspector`, and exits without connecting to any server. In bash you can load it like this:

```bash
source <(mcp-inspector --cli --completion bash)
```

For the other shells, generate the script with `--completion zsh` or `--completion fish`. Regenerate the script after you upgrade the Inspector so that it picks up any new flags.